The coffee chain's barista training bot, built on the Claude API, receives the company's drink guides with every question. Trainees still get milk ratios that are common elsewhere but differ from the house recipes. The developer has started appending corrections one drink at a time.

External knowledge restriction covers all the drinks in one instruction. The prompt explicitly tells Claude to use only information from the provided documents and not its general knowledge.

```text
<documents>
{{DOCUMENTS}}
</documents>

Answer the trainee's question using only information from these drink guides. Do not use your general knowledge.
```

An answer that conflicts with the supplied guides is a hallucination: text that is factually incorrect or inconsistent with the given context. Restricting outside knowledge is an advanced technique for reducing such output. It does not eliminate hallucinations entirely, so critical information should always be validated.